The memory tool needs no prompt instruction to be consulted. On the Claude API, a Claude 4 or later model with the tool enabled automatically checks its memory directory before it starts a task. During the work, it stores what it learns in files under `/memories`. In later conversations, it reads those files back so that earlier work can continue. The application executes each of these file operations, because the tool is client-side.